# Console housekeeping: two things to check before clicking archive

Admins who tidy up a Claude organization should know whether it runs a Linked billing app. Linked billing is a beta Claude API feature that lets a product's customers pay for its Claude usage through their own organization. The app's **Client authentication** tab names two resources that it can't lose safely.

## The default workspace

Requests made with a customer's own access token run here. Archiving the workspace revokes its customers' OAuth tokens and is permanent. Even during a planned move, archiving the earlier workspace is the sixth and last step, taken only if nobody needs it.

If it gets archived too early, the outcome depends on the customer:

- **Has a refresh token:** refreshes fail with `invalid_grant` while no new default workspace is chosen, and once one is, a refresh ends the connection. Halt refreshes at once, choose the new workspace, and link each of these customers again.
- **Has no refresh token:** the access token dies within a few minutes. The customer stays linked after you choose a new default workspace and needs only to approve again.

## The operator service account

This non-human account is the only one that can bill linked customers. With it archived, nothing bills as the app, and `auth.claude.com` turns down every code exchange until the app has a new operator. The Console will say that the service account no longer exists and display **Delete app**. You can leave that button alone, because the app doesn't have to be deleted.

## Both at once

A cleanup that archives the two together can't be repaired from the Console, which is then unable to select a new service account. Contact Anthropic support.